**What to type for a competitor usability review**

Asked by his director to "see how we stack up," junior designer Kofi has collected screenshots of two competing travel apps but has no idea how to phrase the request so that the answer is useful.

Claude Cowork can run a heuristic audit, a scoring of screens against a set list of usability principles. Kofi puts the competitor screenshots, his team's current screens and the team's rubric into one folder, gives Claude access in the Claude desktop app, and sends this prompt:

```
Run a heuristic audit of these competitors. Score each screen against Nielsen's ten heuristics plus our three custom ones, note where each competitor is stronger or weaker than us, and end with the three patterns worth stealing and the three to avoid.
```

Claude writes the scored teardown back to the folder. The prompt works with or without the Design plugin.